**True or false: four claims about Claude's on-demand compaction**

Each claim concerns on-demand compaction, a Claude API beta enabled with the `compact-2026-09-04` header.

**"Claude decides when the conversation gets summarized."** False. The timing belongs to the application. It issues one request containing the `compaction` parameter, gets a summary where a reply would normally be, and continues the conversation from there.

**"Since the summary is plain text, I can tidy it up before storing it."** False. The summary is readable, but it arrives inside a signed block shaped like `{"type": "compaction", "content": "<readable summary text>", "signature": "..."}`. Future requests must send that block exactly as it came. Rewording `content` or dropping `signature` breaks this rule.

**"The summary request should keep my usual system prompt."** True. Use the system prompt and the tools from the rest of the conversation, not a special summarizer setup. If the conversation has neither, the compaction request has neither. A mismatch on a model with preserved thinking invalidates the thinking in whichever turns you keep.

**"Zero top-level token counts mean that nothing was processed."** False. In Anthropic's sample response from `claude-opus-5-6`, both `usage.input_tokens` and `usage.output_tokens` are 0, yet the summarization's tokens are reported one level down. The `usage.iterations` array holds `{"type": "compaction", "input_tokens": 144, "output_tokens": 276}` for that call.